**Moving an already connected add-in to the company organization**

For months Daniel, a recruiter, has used Claude in Outlook, and it has picked up how he writes to candidates. Now IT asks him to sign in to the company's organization, which manages Claude for Microsoft 365 from the Enterprise Admin Console.

Because his add-in is already connected, his first step is to log out. He opens the add-in, selects "Logout" from the "More options" menu, and then selects "Sign out" if asked. After that he can select "Log in" and sign in to the organization.

Daniel should know the cost before he starts. Logging out permanently deletes his saved Outlook conversations, his writing style, and what Claude has learned about his writing. Members who use the Claude add-in in Excel, PowerPoint, or Word also log out first when their add-in is already connected.